**How do I keep my custom system prompt between runs of the Anthropic Computer Use Demo?**

Mount the settings directory. The demo's container keeps settings like the API key and the custom system prompt in `~/.anthropic/`, and mounting that directory makes them persist from one container run to the next. Include this option in `docker run`:

```bash
-v $HOME/.anthropic:/home/computeruse/.anthropic
```

The option maps `.anthropic` in your host home directory to `/home/computeruse/.anthropic` in the container. The README's commands for the Claude API and for both Bedrock options already contain this mount, while its Vertex command does not.